When an enum field in Claude structured outputs must also allow null, wrap it in a two-branch `anyOf` with a null schema as the second branch:

```json
{
  "anyOf": [
    { "type": "string", "enum": ["open", "closed"] },
    { "type": "null" }
  ]
}
```

Schemas with `const` or `allOf` get the same wrapping. A plainer field needs only a type list, such as `"type": ["string", "null"]`. Both forms stand in for `nullable`, an OpenAPI keyword that the API rejects with a 400. On Claude 5.5 and earlier models, certain rules and limits are different.